**Which agreement covers prompts that Claude apps gateway sends to the Anthropic API?**

An organization that routes Claude Code prompts and completions through Claude apps gateway to the Anthropic API is covered on that route by the data-handling agreement it already has. The condition is that the Anthropic API appears among the gateway's configured upstreams, and the coverage concerns the inference path from CLI to gateway to upstream. In the gateway's compliance posture, this point falls under the heading of data residency.